**Q: Finance wants to know which object in Microsoft Foundry holds the billing setup for Claude. Would that be the model we deployed?**

It's one level higher, on the resource. Microsoft Foundry organizes Claude access in two tiers. A Foundry *resource* sits on top and contains both the billing configuration and the security configuration. *Deployments* sit inside it: each one is an instance of a Claude model, and it is what an API request actually calls.

A resource can hold a single Claude deployment or several. So point your finance colleague at the resource, and point developers at the deployments. The order of creation follows the same hierarchy: make the resource, then add Claude deployments within it.